**We always find out about a vendor's rate limits when production starts failing. Isn't that unavoidable?**

No. Anthropic's article "How to integrate APIs seamlessly" (October 27, 2025) says that analyzing an API's documentation upfront helps you identify three things before deployment. The first is the rate limit thresholds. The second is the counting method, meaning whether the vendor counts requests per user, per IP or per API key. The third is the reset windows. Vendors implement rate limiting differently, so the counting method for one API tells you little about another. Doing this analysis first, the article says, prevents the trial-and-error cycle of discovering rate limits through production failures.